According to Anthropic's article "Don't let infrastructure slow down your agent build" (December 14, 2026), creating eval data for an agent often requires working with engineering teams to set up staging or UAT environments. These environments automatically create time-stamped replicas of the backend data needed for eval creation. The article also reports one forward deployed engineer (FDE) engagement in which the eval data held customer PII, so Anthropic agreed to work with it only inside the customer's network.